Lena, a front-end developer, opens her local development site in the preview pane of a Code session. The layout appears, but the web font and an embedded map are missing. She wonders why, since the built-in browser is off.

Where sessions run on the device, Claude Desktop on third-party (3P) applies the egress allowlist, `allowedEgressHosts`, to previewed pages itself, also while the built-in browser is off (before version 6.6395.0, only while it was on). It blocks requests for scripts, fonts, images, frames, or data from hosts other than `localhost` and the listed hosts. From version 20.12914.0, sites in `builtinBrowserAllowedDomains` also load if the built-in browser is on with the `block` policy.

An unset list, or one containing `*`, limits nothing in the preview pane. Some connections that a page's scripts open aren't checked, so Lena's administrator should enforce the limit at the firewall or proxy.